**Q: After a few months, my director will ask whether the monitoring agent was worth it. I was going to report how many findings it produced. Good enough?**

A raw count of findings is not among the measures in Stage 6 (Maintain) of the AI-native SDLC playbook. It names two lagging indicators for the loop in which Claude diagnoses metric breaches.

The first is the share of findings that become merged fixes, which you get by comparing the triage queue with your actual PR history. The second is repeat incidents of the same class. That number should fall over time, because each shipped fix adds a case to the eval suite: an eval that gives the agent the request that led to the incident and fails if the fault comes back.